**Q: The dry run for my Claude eval is off from the approved plan by just one case. Close enough to go ahead?**

No. In eval hill-climbing, where a Claude app is changed and re-scored on a fixed eval under a plan you signed off on, a dry run that resolves a different case count than the plan is a stop. It should not be handled as a warning that the pass continues past.

To make the mismatch visible, have the runner print what it actually resolved before the pass begins:

```
case count × reps × model × estimated cost
```

Compare that line with the approved plan. The check costs at most one case, while the full pass spends all of them.